A developer who wants to be guided from a plugin idea all the way to a tested Claude Code plugin can use a workflow written for that purpose. It proceeds in six broad steps. Requirements are understood first, then components are designed and details clarified, after which the plugin is implemented according to best practices, validated and tested. This end-to-end workflow is the `/plugin-dev:create-plugin` command, shipped with the plugin-dev toolkit in the anthropics/claude-plugins-official repository on GitHub.